Which teams doubled their usage this month? An admin can ask that in everyday words and receive charts in return, which can then be exported. Anthropic gives this question as its example of plain-language questions, one of the four analytics and cost controls that it announced to give Claude Enterprise admins more visibility and control over Claude spend.